**Deleting a schema property or adding a data source in Notion**

Removing a property from a Notion schema is done by setting it to `null` in an update to the data source that owns the schema. The same update call, `PATCH /data_sources/{id}`, can alter `properties`, change the `title` or change trash status. When a database that already exists needs an additional data source, the request sends `{parent:{database_id}, title?, properties}`, with `title` optional. The notion plugin's notion-api reference in the anthropics/claude-tag-plugins repository lists that request as `POST /data_sources`.